**Missing MCP servers or IDE connection in a bare Claude Code session**

If an MCP server doesn't connect in a Claude Code session launched with `--bare`, the likely reason is that it wasn't given on the command line, which bare mode requires. Supply it there, for example with `--mcp-config <file-or-json>`. An interactive bare session also won't connect to the IDE automatically; adding `--ide` enables that connection. The MCP limit holds fully from v2.1.286, because earlier interactive bare sessions connected the same servers as normal sessions.